The clinical-trial-protocol skill in Anthropic's anthropics/healthcare repository sets visit windows, the allowed timing range around each visit, for its Schedule of Activities. Screening lasts ≤28 days and baseline falls on Day 1. Early visits have a window of ±1-3 days, mid visits ±3-7 days, late or monthly visits ±7-14 days, and follow-up visits ±14-28 days.